**Making a Claude Code variable apply on every run**

If a variable should be in force on each run of `claude`, however the program gets started, it belongs in a Claude Code settings file, in the `env` block of `settings.json`. For a value needed only during the current terminal session, setting it in the shell before starting `claude` is enough. That shell value does not outlast the terminal session in which it was assigned, whereas the settings-file entry is picked up again at each launch.